**Does the Zoom plugin for Claude have anything for native iPhone apps where I design the whole video screen myself?**

Yes. The partner-built Zoom plugin in Anthropic's knowledge-work-plugins GitHub repository contains a skill named `zoom-video-sdk-ios`, which covers the Zoom Video SDK for native iOS apps. Its description says to use it "when building custom iOS video sessions with full UI control, token-based session auth, and event-driven media/participant flows." That names three areas: an interface that the app developer controls fully, session authentication based on tokens, and media and participant handling driven by events. The skill is defined in `partner-built/zoom-plugin/skills/video-sdk/ios/SKILL.md`.